While connecting a recipe app's App Engine backend to the Claude API, a developer starts hunting for Google's signing keys, assuming he must hand them to Anthropic so its identity tokens can be checked.

That search is unnecessary. Under Workload Identity Federation (WIF), where a workload exchanges a Google-signed identity token for a short-lived Claude API access token, the token signer is registered as a federation issuer. Google makes its OpenID Connect (OIDC) discovery document public, so the issuer uses discovery mode and Anthropic can validate tokens through standard OIDC discovery. The issuer definition is:

```json
{
  "name": "gcp",
  "issuer_url": "https://accounts.google.com",
  "jwks": { "type": "discovery" }
}
```

He can enter these values in the Claude Console's **Connect workload** wizard or send them to the Admin API. Validation through discovery needs no extra Google Cloud configuration.